"Will anything actually be running afterward, or is this just a plan?" Lena's cofounder asks when she proposes spending an afternoon on a guided agent build for their bicycle-rental company.

Something will be running. After using launch-your-agent, the Claude Code skill from anthropics/launch-your-agent, the user has a live managed agent on Claude Managed Agents, visible in their own Console. It consists of an agent, an environment and a graded run, meaning a run scored against the founder's own definition of done. A fourth piece is conditional: a scheduled deployment is included if the task recurs. If Lena builds a nightly fleet report, she ends with all four pieces. If she builds something that does not recur, she ends with the agent, the environment and the graded run.